**What `"defer_loading": true` does and does not remove**

`"defer_loading": true` on a Claude API tool definition withholds the tool from Claude's context window until Claude discovers it with the tool search tool (Claude 4.5 and later models).

```json
{
  "name": "search_files",
  "description": "Search through files in the workspace",
  "input_schema": {
    "type": "object",
    "properties": { "query": { "type": "string" } },
    "required": ["query"]
  },
  "defer_loading": true
}
```

The flag does not shrink the request. This whole definition has to appear in `tools` on every call, because the API searches it server-side and uses it to expand `tool_reference` blocks, the pointers to discovered tools.